Paralegals at a small firm hand a Claude API agent a stack of leases and wait for a comparison table. The agent calls Claude, runs a document search tool, calls Claude again, and repeats until the table is ready. The developer has been timing only the first model call, and the number looks fine even though the paralegals complain about the wait.

The metric that matches their experience is time to last token, abbreviated TTLT. It measures how long passes until the full task is finished, and it includes every model call and every tool run along the way. For the lease agent, the clock starts when the request comes in and stops when the finished table is out. A slow search tool counts toward TTLT just as a slow model call does.